**Comparison: exploring and updating in the Process Street integration for Claude**

"Explore and update your Process Street data" is the tagline of the Process Street listing on the Claude marketplace at claude.com, where the integration can be added to Claude. Its two verbs are a useful way to compare the 24 tools, or named operations, that the integration lists for workflows, workflow runs, tasks, data sets, form fields, approvals and users.

Each tool name starts with a verb. Fifteen begin with "list" and three with "get", which makes 18 names on the exploring side. The other six begin with "assign", "create" or "delete", two of each.

The balance differs by subject:

| Subject | "list" or "get" names | "create" or "delete" names |
|---|---|---|
| Data sets | `listDataSets`, `listDataSetRecords`, `getDataSetRecord` | `createDataSetRecord`, `deleteDataSetRecord` |
| Form fields | `listFormFields`, `listFormFieldOptions`, `listFormFieldValues`, `listFormFieldValuesByTask` | none |
| Approvals | `listApprovals` | none |
| Users | `listUsers` | none |

Data sets appear in both columns, and both of their create and delete names refer to records. The tools named for form fields, approvals and users all start with "list".

On the purpose of the whole set, the listing says that the integration provides real operational context together with a controllable, auditable way to work inside existing processes. It also claims that teams find it easier to get answers and take action directly within Process Street as a result.